Adjusting the thinking allowance turn by turn, say 4,000 tokens for one message and 12,000 for the next, has a side effect on Claude Haiku 4.5: the messages cached earlier in the conversation miss. A single value held across all requests in the conversation avoids that. The value in question is `budget_tokens`, which configures extended thinking, a deprecated feature of the Claude Messages API.